**Strict tool use + zero data retention on Claude: compatible?**

Yes, with conditions. Strict tool use, enabled by `strict: true` on a tool definition, has a zero data retention (ZDR) status of eligible, but qualified. Two points make up the fine print. First, restrictions apply to Covered Models, so check whether the model you call is one of them. Second, one item is still kept for a while: the JSON schema is cached for up to 24 hours since last use. Your prompts and Claude's outputs are not stored. These terms apply to the Messages API endpoint, `/v1/messages`.